A plant-identification app spun off from its parent company and set up a fresh Google Cloud organization in August 2024. Its developer never configured any sharing rules, yet the setup for Anthropic's bucket stops with "One or more users named in the policy do not belong to a permitted customer."

The cause is a default. Domain-restricted sharing is switched on for Google Cloud organizations created on or after May 3, 2024, and it limits IAM grants to members of your own organization. Customer-owned storage in Enterprise Frontier Safeguards (EFS, in beta) holds a workspace's Sealed Safety Data in your bucket, so its Terraform setup file has to grant access to Anthropic's accounts, which are outsiders to the organization.

The fix is to allow the required accounts (seven Anthropic accounts and the project's Cloud Storage service agent) in the organization's policy, then apply the file again.